# Defining a Structured Output Class in the Anthropic PHP SDK

Structured outputs on the Claude API make Claude's response follow a JSON schema. In the Anthropic PHP SDK, you can describe that schema as a PHP class instead of writing JSON by hand.

**Step 1: Mark the class as a model.** A schema class implements the interface `Anthropic\Lib\Contracts\StructuredOutputModel` and uses the trait `Anthropic\Lib\Concerns\StructuredOutputModelTrait`. Nested classes follow the same pattern.

**Step 2: Declare typed public properties.** The SDK maps native PHP 8 types to JSON Schema, so `string` becomes `"string"` and `int` becomes `"integer"`.

**Step 3: Attach constraints.** Import `Anthropic\Lib\Attributes\Constrained` and place `#[Constrained(...)]` above the property that needs a description, a format or a range.

**Step 4: Name the element class for arrays of objects.** PHP's `array` type says nothing about its contents, so pass the nested model as `itemClass`.

```php
use Anthropic\Lib\Attributes\Constrained;
use Anthropic\Lib\Concerns\StructuredOutputModelTrait;
use Anthropic\Lib\Contracts\StructuredOutputModel;

class Address implements StructuredOutputModel { use StructuredOutputModelTrait; public string $street; }

class Profile implements StructuredOutputModel
{
    use StructuredOutputModelTrait;

    #[Constrained(description: 'Age in years', minimum: 0, maximum: 150)]
    public int $age;

    #[Constrained(format: 'email')]
    public string $email;

    #[Constrained(itemClass: Address::class, minItems: 1)]
    public array $addresses;
}
```

In this example, `$addresses` is a list of `Address` objects with at least one entry. The value of `minItems` matters: the API enforces it only when it is 0 or 1. Setting it to 1, as `Profile` does, keeps it within that range, so the requirement of a non-empty list travels to the API as part of the schema.